Trap #3 in the scientific-problem-selection skill of Anthropic's Bio-Research plugin is "Jumping on the First Idea." It warns against treating research ideas with reverence instead of skepticism, because confirmation bias sets in quickly. The better approach it recommends is to treat new ideas like leeches trying to steal one's time, to look for the warts, and to develop several ideas in parallel and comparison shop. Its self-check asks whether the user has critically evaluated at least 3-5 alternative approaches.